**`sandbox_egress_restricted` error code**

`sandbox_egress_restricted` is an error code that the Claude Admin API's beta Rotate Tunnel Token endpoint (`POST /v1/organizations/tunnels/{tunnel_id}/rotate_token`) can return when asked to rotate an MCP tunnel's token. It comes with HTTP status 403 and appears as the value of `error.details.error_code` in the response body. The general HTTP errors are possible too. The endpoint is deprecated in favor of `/v1/tunnels` on the Claude API and will be removed after a migration window.